# Recipe: Two Shell Functions for Switching `ant` Between Clouds

Anthropic's `ant` CLI takes the first credential that matches in a fixed order, so moving between cloud platforms in one terminal means clearing variables as well as setting them. These functions handle Claude Platform on AWS (`ant` 1.42.0 or later) and Claude Models on Google Cloud (Anthropic managed).

```sh
use_google() {
  export ANTHROPIC_GOOGLE_CLOUD_PROJECT="<project>"
  export ANTHROPIC_GOOGLE_CLOUD_WORKSPACE_ID="<workspace-id>"
  ant auth status
}

use_aws() {
  unset ANTHROPIC_API_KEY ANTHROPIC_AUTH_TOKEN ANTHROPIC_PROFILE
  unset ANTHROPIC_GOOGLE_CLOUD_PROJECT ANTHROPIC_GOOGLE_CLOUD_WORKSPACE_ID
  unset ANTHROPIC_GOOGLE_CLOUD_LOCATION
  export AWS_REGION="<region>"
  export ANTHROPIC_AWS_WORKSPACE_ID="<workspace-id>"
  ant auth status
}
```

**`use_google`** sets the two variables that point `ant` at Google Cloud. The flags `--google-cloud-project` and `--google-cloud-workspace-id` are the equivalents. Other credentials can take precedence over these settings, so read the status output before trusting the switch.

**`use_aws`** removes six variables, each of which wins over the AWS settings. Two further things outrank AWS and aren't covered by the function: Workload Identity Federation variables must be absent, and commands must leave out `--profile`. When the status line names something other than AWS, one of these is still present.

**Credentials.** The function sets no secret. Requests are SigV4-signed from the AWS default credential chain, which may find `AWS_PROFILE`, SSO, environment keys or a role. To authenticate with an API key generated in the AWS Console, export `ANTHROPIC_AWS_API_KEY` or pipe the key to `--aws-api-key-stdin`.

**Host.** `ANTHROPIC_BASE_URL` can stay as it is, since AWS requests use neither it nor `--base-url`. To override the gateway URL, add `ANTHROPIC_AWS_BASE_URL` to the function or pass `--aws-base-url`.